A startup that sells evidence-collection software to in-house legal teams wants to add employees' work in Claude apps as a data source. Its product lead asks two things: which customers can turn it on, and what arrives for each conversation?

The session transcript endpoints of the Compliance API fit, and they are available only to Claude Enterprise organizations, so the connector should be offered to those customers alone. The endpoints expose transcripts to compliance reviewers and support eDiscovery (electronic discovery) exports and data loss prevention (DLP) enforcement.

Each session is a single conversation with Claude in an app or agent such as Cowork or Claude Code. Its transcript is the sequence of user prompts, assistant responses, and tool calls with their results, so the startup's data model needs room for tool activity as well as messages. Coverage of some products is in beta.